**Q: I set a 24-hour token window in Claude Desktop on 3P and assumed everyone's allowance would reset at midnight. People are resetting at different times. Is that a bug?**

That is the expected behavior. The key `inferenceTokenWindowHours` ("Token cap window", since version 1.2581.0) sets the length of a window in hours, as an integer from 1 to 720. It works with `inferenceMaxTokensPerWindow`, the cap on each user's input and output tokens per window, and the count resets to zero when a window ends.

Each user's window starts the first time they use the app after their previous window ends. Someone who starts a new 24-hour window at 2 p.m. has it end at 2 p.m. the next day, so 24 hours does not mean midnight to midnight.